Controlling recording in a Zoom Meeting SDK app on Linux begins with obtaining an `IMeetingRecordingController*` from the meeting service:

```cpp
IMeetingRecordingController* recordCtrl = 
    m_pMeetingService->GetMeetingRecordingController();
```

Other features follow the same pattern. Video control comes from `GetMeetingVideoController()` (`IMeetingVideoController*`), audio control from `GetMeetingAudioController()` (`IMeetingAudioController*`), participants from `GetMeetingParticipantsController()` (`IMeetingParticipantsController*`) and chat from `GetMeetingChatController()` (`IMeetingChatController*`). The partner-built Zoom plugin's Linux reference places all five getters on the `IMeetingService` interface.